`environments.HandleItemOptions` carries the details of one claimed work item into `worker.HandleItem` in the Go SDK for Claude Managed Agents self-hosted workers. Since Go offers no `RunOne` convenience, you build these options once for each item that `poller.Next()` yields. The session ID lives at `item.Data.ID`, and `item.Secret` must be included or sessions with memory stores fail at claim time.

```go
worker.HandleItem(ctx, environments.HandleItemOptions{
	WorkID:         item.ID,
	EnvironmentID:  item.EnvironmentID,
	SessionID:      item.Data.ID,
	EnvironmentKey: environmentKey,
	WorkSecret:     item.Secret,
})
```